**A colleague told me the Notion connector in the Claude marketplace has about two dozen tools and that they all share a naming pattern. True?**

Your colleague is right on both points. The Notion connector lists exactly 24 tools in the Claude marketplace, and every name begins with the prefix `notion-`. Three examples are `notion-search`, `notion-fetch` and `notion-memory-search`. The rest of the list follows the same pattern, with lowercase words joined by hyphens, as in `notion-create-pages`, `notion-create-database`, `notion-get-comments`, `notion-upload-skill` and `notion-list-recent-pages`. Those names point to pages, databases, comments, skills and page lists as areas that the tools cover.